Elena is a program manager at a retailer, and an agent project kicks off on Monday. She has heard that such projects stall while waiting on other teams, and she wants to know what to ask for immediately.

Anthropic's article "Don't let infrastructure slow down your agent build" (December 14, 2026) lists eight things to request in week one:

- Production data access
- Backend access and capacity
- A test case schema and data intake
- An MCP gateway, one endpoint in front of the MCP servers through which the agent reaches systems
- An agent runtime, the place where the agent runs
- An observability platform for run transcripts
- An evaluation harness that runs and scores test cases
- Security and compliance requirements

Anthropic's reasoning is that each requirement often depends on another team, and the delays accumulate into months. Elena can send all eight requests in the first week.